**Q: My repo uses pnpm, and `/rewind` in Claude Code skipped a path that goes through a link. How do I undo Claude's change there?**

It depends on who made the link. If the skipped path is, or goes through, a link you created, such as with pnpm or a dotfile manager, undo the change another way: ask Claude to reverse its edits, or edit the file yourself. The `/rewind` code restore left that file untouched when it showed `Restored the code, but skipped N files`, so the edits are still in place.

If you didn't create the link, be more careful. Inspect the path before you trust its contents.